A fitness app's support agent runs on self-hosted Claude Managed Agents and needs its own OAuth token for a membership MCP server. The operator's draft settings allow only the MCP server's host, and a colleague asks how the server will reach the login service.

Workload authorization grants (beta) involve trading a signed JWT at an authorization server, so more hosts are needed. The settings file must allow the host and port of three things under `mcp.allowed_hostnames`: the MCP server, the authorization server, and its token endpoint.

```yaml
mcp:
  allowed_hostnames:
    # Keep your other entries here
    - mcp.example.com:443
    # The issuer URL and the token endpoint share this host
    - login.example.com:443
```

Two entries are enough here because the issuer URL and the token endpoint share a host. A token endpoint on a different host needs its own entry. Each entry names its port, since one without a port allows every port.